**Decision Guide: Which Team Gets the Ticket?**

Routing is the step in which Claude recommends a team or queue for a support ticket. The ticket-triage skill in Anthropic's customer-support plugin (knowledge-work-plugins repository) names six destinations and chooses among them by category and complexity. The questions below restate its rules.

**Is it a how-to question, a known issue with a documented solution, a billing inquiry or a password reset?** The ticket goes to Tier 1, which is frontline support.

**Is it a bug that requires investigation, a complex configuration, integration troubleshooting or an account issue?** Tier 2, the senior support group, takes it.

**Is it a confirmed bug that needs a code fix, an infrastructure issue or performance degradation?** Engineering is the destination.

**Is it a feature request with significant demand, a design decision or a workflow gap?** Product should receive it.

**Is it a data access concern, a vulnerability report or a compliance question?** It belongs with Security.

**Is it a refund request, a contract dispute or a complex billing adjustment?** Billing/Finance handles it.

Three subjects are split across destinations and need a closer look. Bugs divide by how much is known: one that still requires investigation goes to Tier 2, and one that is confirmed and needs a code fix goes to Engineering. Billing divides by complexity, since ordinary inquiries stay with Tier 1 while refunds, disputes and complex adjustments move to Billing/Finance. Access problems divide as well, with password resets handled by Tier 1 and account issues handled by Tier 2.